# Checklist: Reviewing Write Access Before Creating the Claude Code App on GHES

Claude Code supports self-managed GitHub Enterprise Server (GHES) instances on Team and Enterprise plans. During the guided setup, clicking **Continue to GitHub Enterprise** takes the Owner's browser to the GHES instance with a pre-filled app manifest, which is the configuration of the GitHub App about to be created. The Owner reviews it at this point. After the Owner clicks **Create GitHub App**, GHES redirects back to Claude and the app credentials are stored automatically.

The manifest requests read and write access on five permissions. Match each one to the work it enables:

- [ ] To clone repositories and push branches, the app needs **Contents**.
- [ ] To create PRs and post review comments, it needs **Pull requests**.
- [ ] To respond to issue mentions, it needs **Issues**.
- [ ] To post check runs from Code Review, Claude Code's automated pull request reviewer, it needs **Checks**.
- [ ] To create a webhook on a plugin marketplace repository, it needs **Repository hooks**.

The last item is tied to a specific setting. The webhook is created when **Sync automatically** is turned on for a marketplace on the **Marketplaces** tab or page in claude.ai's **Organization settings**.

Plugin marketplaces hosted on a GHES instance are a supported feature, but their credential requirements vary by surface. Confirm what each surface needs before telling developers to use a marketplace hosted on the instance.